**Is a 20-second idle limit long enough?**

Twenty seconds is too short an idle timeout for a stream of Claude structured outputs. Such a stream, which carries a response that follows a schema, can pause for a long time, and the events that the API sends during the pause may arrive with 30 seconds between them. The timeout should exceed 30 seconds for that reason. Those events are called `ping` events.